**I run `docker compose down -v` to reset things. Will uploaded files survive?** *One-host Claude Managed Agents stack, about to add file storage.*

No. That command deletes the stack's `files` volume along with every file in it, and this volume is where the Files API (in preview on self-hosted servers) keeps files once you add this to `compose.config.yaml`:

```yaml
files:
  store: {backend: directory, directory: {path: /srv/files}}
```

Drop the `-v` habit on any stack whose files matter, and back up the store yourself, since a database backup doesn't include file contents. Before you add the setting, confirm that the host has 1 GiB of memory to spare.